A catering marketplace shut down a prototype that charted Claude usage events. Its developer left two secrets in place, expecting them to lapse, and later searched the Claude Console for the one starting with `sk-ant-api01-` without finding it.

That secret is a Compliance Access Key, a key for the Compliance API, and such keys have no automatic expiry. Someone has to delete it, and the place is claude.ai: open **Organization settings**, choose **API**, and use the **Keys** section of that API settings page.

The second secret begins `sk-ant-admin01-`, which makes it a Console Admin API key. It is removed elsewhere, on the Admin keys page of the Claude Console at `platform.claude.com/keys/admin-keys`.

Either deletion takes effect on the next request with no grace period, so the developer first checks that nothing else still uses these keys.